An engineering team needs a spec it can plan against, with the worrying points already marked. In Claude Academy's AI-native SDLC playbook, Claude writes that document and the product owner only reviews it. The input is an approved intent.md, which states the request. While drafting, Claude follows the organization's skills, which hold its policies for brand, security, compliance and UX. The output is spec.md, covering both requirements and design. The playbook calls this step the requirements and design play, and it starts only once the product owner has approved the intent.